Reading a user's documents, such as a contract in Documents or outlines in Downloads, is something most Claude for Legal skills need to do. A plugin installed for a single project (project scope) cannot read files outside that project's folder. For this reason Anthropic's QUICKSTART.md advises installing for all projects, known as user scope. The guide concedes that project scope feels safer, but says the wider scope only lets the plugin run from any folder. Its reach stays limited to files in the current directory and files the user explicitly points it at.